**Can I name a server "Team Search (prod)" in `managedMcpServers`?**

That name fails validation in Claude Code. A server name in `managedMcpServers`, the managed setting (v2.1.259 or later) that provides remote MCP servers to every user, may use only letters, numbers, hyphens, and underscores. Spaces and parentheses are out, so choose something like `team-search_prod`:

```json
{
  "managedMcpServers": {
    "team-search_prod": {
      "type": "http",
      "url": "https://search.example.com/mcp"
    }
  }
}
```

A second character rule covers the whole entry: no key or value may contain control characters or invisible formatting characters. An entry can therefore look right on screen and still be rejected. Claude Code drops an entry that breaks either rule, records a notice in `/status`, and still loads the others.